**How should I order the work for a Claude Haiku 3 to Claude Haiku 5.5 upgrade of our Messages API code? I want to split it into tickets.**

Use two stages. Stage one is everything that code on Claude Haiku 4.5 would need: recount tokens, move from `budget_tokens` to adaptive thinking, select content blocks by `type`, remove `temperature`, `top_p` and `top_k`, replace assistant prefills, update computer use, and handle stored thinking blocks correctly.

Stage two holds the changes specific to Claude Haiku 3 and Claude Haiku 3.5:

- the model ID
- the code execution and text editor tool versions
- the `refusal` and `model_context_window_exceeded` stop reasons
- trailing newlines in tool call string parameters
- a review of your prompts

Finish stage one first. The same order applies if you start from Claude Haiku 3.5.